Once a Claude Managed Agents session is under way, editing the agent's `system` field is not an option, since that field cannot change during the session. A developer who wants the agent to start writing its summaries as bullet lists, for example, sends an event in its place. The instruction takes hold on the turn where it is sent and continues through all later turns. The event that does this is `system.message`.